Automatic caching, when Anthropic released it for the Messages API on February 19, 2026, was offered on two platforms: the Claude API and Microsoft Foundry. It cached a request's last cacheable block once a single `cache_control` field was added to the request body. The existing block-level cache control was not replaced. Both mechanisms worked alongside each other, so a developer who wanted fine-grained optimization could combine block-level control with the automatic behavior.